Partial output, meaning what a model produced before refusing midway, is treated by mode under server-side fallback, the Claude API beta that retries refusals on another model. A non-streaming response leaves it out of `content`, and the fallback model starts without it, although it is billed and shown in `usage.iterations`. A stream withdraws nothing: the fallback model continues from the first model's `text` blocks only, while other blocks stay in `content` unread. Requests that enable Resumable Messages follow different rules for which blocks stay in `content`.